**Staleness checks in write tools**

A staleness check is a safeguard that a write tool, such as an edit tool, can include in an agent harness. Its purpose is to keep Claude from overwriting a file that has changed since it was last read. Anthropic's article on agent harness design mentions it while discussing dedicated tools, which give the harness an action-specific hook with typed arguments that it can intercept or gate.